Henrik's bank runs PingFederate rather than PingOne, and he has been asked to let staff reach the company's Claude Enterprise plan with their existing logins. The PingOne click paths he found do not match his screens.

Claude supports PingFederate for single sign-on, with a general approach rather than fixed clicks, because PingFederate configurations vary significantly by version and deployment. Henrik creates a new SP Connection (service provider connection) using the SP metadata from the WorkOS setup flow in Claude's Identity and access settings. He configures the Attribute Contract so that it includes `email`. In the Adapter Mapping, he maps that email attribute to each person's primary email field. The work requires PingFederate Admin access, plus the Owner or Primary Owner role in Claude for Team and Enterprise plans, or Admin for Console organizations.